# Design note: how a memory note gets written in Claude Desktop on 3P

Memory in Claude Desktop on third-party (3P) is a set of short Markdown files. Claude writes them during tasks to record working preferences, project context, and corrections, and reads them when later sessions start. From version 20.3155.0, Chat conversations outside a project read and write them too, except in Claude for Government. A scheduled task in the Claude tab outside a project may read the files but doesn't save to them.

**Deciding to save.** In 20.24353.0 or later, Claude also considers after an answer whether something belongs in memory. Every such check resends the conversation to the inference provider and uses more tokens. Turning memory off avoids the cost.

**Deciding what to write.** Since 20.10192.0, Claude is told to record what the user said, not its own conclusions, and to keep private details such as health conditions, pay, or ID numbers only when the user asks it to remember them. Version 20.12914.0 adds an instruction to update a private detail already on file when the user says it has changed. Claude Desktop doesn't verify the files against these instructions.

**Screening.** In 20.12914.0 or later, before a note is saved in the Claude tab, a Claude model on the organization's inference provider examines it for planted instructions, such as ones from a web page. The whole note goes to the provider, and the check counts toward the user's token limit. A failing note is not saved. When the check takes longer than 10 seconds or the provider returns an error, the note is saved anyway, unless `skillScanningEnabled` is `true`.